**What the fallback state is for**

The fallback state belongs to client-side fallback, one of the ways Claude Platform gets a declined request answered by a different model. Its role concerns the turns after the refusal: client-side fallback uses it to keep the conversation on the model that supplied the answer. When Claude Opus 5 refuses and Claude Opus 4.8 (`claude-opus-4-8`) responds, for instance, the fallback state is the means by which the dialogue continues on Claude Opus 4.8. It is the client-side counterpart of sticky routing, which does this job for server-side fallback.